Which Opus version adds the least fixed overhead when Claude is free to decide whether to call a function? A developer on a hiking-trail guide with a trail-conditions tool wants that answer before picking a model.

The overhead is the tool use system prompt that the Claude API inserts automatically when a request provides at least one tool. With `tool_choice` set to `auto` (the default) or `none`, it measures 285 tokens on Claude Opus 5.6. Claude Opus 5.5 and Claude Opus 5 each use 286, and Claude Opus 4.8 uses 290. The older versions are heavier: 675 tokens on Claude Opus 4.7, 497 on Claude Opus 4.6 and 496 on Claude Opus 4.5.

These counts exclude the trail tool's definition and the `tool_use` and `tool_result` blocks. They are added to normal input and output tokens, and per-token prices vary by model, so the cost comparison needs both.